The legal-clinic memo skill in Anthropic's claude-for-legal repository scripts what Claude says when a configured research tool gives thin coverage. The message begins: "The search returned [N] results from [tool]. Coverage appears thin for [rule / issue]." Four options follow: (1) broaden the search query, (2) try a different research tool, (3) search the web, with results tagged `[web search — verify]` and checked against a primary source before anyone relies on them, or (4) leave `[RULE TO VERIFY]` and stop. It ends by asking, "Which would you like?"